**Wait, redirect or stop: three responses to a long-running outcome**

Picture an operator watching the event stream of a Claude Managed Agents session (beta, header `managed-agents-2026-04-01`) that is building a spreadsheet toward an outcome, a target result that a grader scores against a rubric. The stream carries two kinds of evidence. Messages, tool use and other `agent.*` events show how the work itself is advancing. The `span.outcome_evaluation_*` events, which a session emits only when it is outcome-oriented, show how many iteration loops have run and how the grader's feedback process is going.

| What the operator sees | Response | Event to send |
| --- | --- | --- |
| `span.outcome_evaluation_ongoing` heartbeats | Wait | None |
| Tool use heading in an unwanted direction, goal still right | Redirect | `user.message` |
| The goal itself is no longer wanted | Stop | `user.interrupt` |

**Waiting** is the default. The agent needs no prompting and continues until it succeeds or runs out of iterations. Heartbeats mean that the grader is busy. They contain no hint of its thinking, since that reasoning is opaque, so nothing about the coming verdict can be read from them.

**Redirecting** is optional. A `user.message` event sent during the run directs the agent's work as it progresses, for instance by naming the sheet layout that the operator prefers.

**Stopping** clears the way for something different. A `user.interrupt` event pauses work on the current outcome, and the `span.outcome_evaluation_end` event is marked with the `result` `interrupted`. A new outcome can then be started.